Ananya works on a help desk tool for a law office. Support staff keep asking to see and adjust the preferences attached to a person's Zoom Phone account from inside the tool, and she needs to know which permissions cover that.

Those preferences are a user's profile settings, and they use the `user_setting` resource. The Zoom plugin in Anthropic's knowledge-work-plugins repository lists the granular OAuth scopes, the permission strings tied to each Zoom API endpoint, in `skills/oauth/references/granular-scopes.md`. "Get a user's profile settings" uses `phone:read:user_setting`, and "Update a user's profile settings" uses `phone:update:user_setting`. Each is also available with `:admin` or `:master`.

These differ from the `user` scopes listed for the profile itself. All the forms that Ananya can choose from are:

```
phone:read:user_setting
phone:read:user_setting:admin
phone:read:user_setting:master
phone:update:user_setting
phone:update:user_setting:admin
phone:update:user_setting:master
```